Create Skill Version is a method in the beta section of the Claude API reference. It creates a new version of a skill that already exists. The HTTP method is POST, and the path places the skill's identifier between `/v1/skills/` and `/versions`:

```
POST /v1/skills/{skill_id}/versions
```

The skill's files travel in the form-data body, and a successful call returns a `BetaSkillVersion` object.